Production SDK workers on a self-hosted Claude Managed Agents server follow the rules for all workers (one container per session, the work item's secret in place of the environment key, a reachable server address) and add two more. First, build on the latest SDK version, whose worker waits for approvals and never runs denied tool calls. Second, don't use the samples from "Run the SDK worker inside the sandbox" unchanged. They read the environment key, which a session's container must not receive.